Claude Opus 5 (`claude-opus-5` on the Claude API) carries a retirement commitment: it will be retired no sooner than July 24, 2027. The date is the earliest possible retirement day, not a fixed shutdown date. It falls one year after the model's release on July 24, 2026. The model's status is Active (legacy), and Claude Opus 5.6 is the current Opus model.